**I'd like to measure a threaded conversation's size before the next turn, and maybe move some of these chats into batch jobs. Does `thread` work in either place?**

It works in neither. Message threads, the Messages API beta (header `message-threads-2026-08-12`) in which the server briefly stores a conversation so that later requests send only new messages, don't support token counting or Message Batches.

To size the conversation, count your own copy of it in full, together with `system` and `tools`, and without `thread`. Include those two fields even though continue requests leave them out. For the batch jobs, leave `thread` off; it is a field for ordinary `POST /v1/messages` requests.